A plugin's `agent` setting was deprecated in Claude Code 2.1.323 (November 12, 2026). Deprecation did not switch it off, and the setting still applies. What the release added was a warning, shown at startup and in the output of these two commands:

```bash
claude plugin list
claude plugin validate
```